**Programmatic check (eval grader)**

A programmatic check grades a Claude app's output with code instead of a model. Typical forms are exact match, contains-substring, JSON validating against a schema, a classification label from a fixed set, code compiling, and a test passing. The check is deterministic and free. It suits constrained outputs: a number, a label from a closed set, structured data, or a pass/fail. On free-form prose with many valid phrasings it is brittle, and a judge model (a model call that grades the output) is the better grader.